**New custom theme…** is the entry at the end of Claude Code's `/theme` list that creates a custom theme interactively. After selecting it, you give the theme a name and then pick individual color tokens to override. A color token is a named interface color, such as `error` or `success`. The interactive editor shows the tokens with a live preview. To edit an existing custom theme, highlight it in the list and press `Ctrl+E`.